**Getting a Claude API key to an application without publishing it**

An application needs its Claude API key, yet the key must not end up in a public repository. The right storage depends on where the application runs. On a local machine, the key can sit in a dotenv (`.env`) file, provided that the file is added to the ignore file of the source control system; with git, that is `.gitignore`. In the cloud, dotenv files should give way to encrypted secret storage from the provider's secret management solution. In both settings, the application receives the key through an environment variable.